While reviewing a settings file, Priya, a release engineer, notices that her team spells repository names inconsistently: `acme-private-api` in one place, `Acme-Private-API` in another. She starts drafting several copies of a blocking rule, one for each capitalization.

One copy is enough. When a Claude Code deny or ask rule targets a parameter of an MCP tool, Claude Code ignores letter case in both the parameter's name and its value. Her single rule for the server named `github` is:

```json
{
  "permissions": {
    "deny": ["mcp__github__create_pull_request(repo:acme-private*)"]
  }
}
```

It blocks a call whose `repo` value begins with `acme-private`, `Acme-Private` or `ACME-PRIVATE`, and case in the name `repo` makes no difference either. An ask rule, which shows a permission prompt, matches the same way. These rules work in settings files from Claude Code v2.1.352 onward.